A budget analyst notices that a colleague down the hall can choose a model in Claude Desktop that she doesn't see. Both use agency laptops connected to Claude for Government, so she asks desktop support to "copy his settings onto my machine."

Copying device settings won't grant the model. In Claude for Government, model access is controlled through seat tiers. A user has a seat tier, and the tier has models enabled on it; each Claude Desktop user needs a tier with at least one model enabled. The device's configuration profile, which tells the app where to reach Claude for Government, needs no change.

Desktop support should send the request to the tenant administrators, who can check which seat tier the analyst has and whether that model is enabled for it. It's also worth confirming her app version, because a model can need a newer version of Claude Desktop.